**Lab exercise: laying the groundwork for GitHub Actions to call Claude**

In this lab you create the two Workload Identity Federation (WIF) resources that a federation rule later ties together: an issuer and a service account. You work in Python against the Claude Admin API, signed in as an organization admin, with an `org:admin` token in `ANTHROPIC_AUTH_TOKEN` and `ANTHROPIC_API_KEY` unset.

**Part 1: register the identity provider.** A federation issuer makes an OIDC identity provider known to your organization. Its `jwks` field, a discriminated union, decides how Anthropic retrieves the provider's signing keys. For GitHub Actions, use discovery.

```python
import anthropic

client = anthropic.Anthropic()

issuer = client.organization.federation.issuers.create(
    name="github-actions",
    issuer_url="https://token.actions.githubusercontent.com",
    jwks={"type": "discovery"},
)
print(issuer.id, issuer.issuer_url)
```

Check that the printed ID begins with `fdis_`.

**Part 2: create the identity to act as.** A federated token acts as a service account, which is a non-human identity. Set its `organization_role` to `developer`.

```python
service_account = client.organization.service_accounts.create(
    name="inference-worker", organization_role="developer"
)
print(service_account.id, service_account.name)
```

The endpoint answers with the account it just made:

```json
{
  "id": "svac_...",
  "name": "inference-worker",
  "organization_role": "developer",
  "created_at": "...",
  "type": "service_account",
  "...": "..."
}
```

**Part 3: record both IDs.** Keep the `fdis_...` and `svac_...` values. A federation rule refers to the first as `issuer_id` and to the second as `service_account_id` within its `target`.